**`content` blocks in a resuming batch request**

The `content` blocks (`Content` in C# and Go) of earlier responses are what a supported model such as `claude-opus-5-6` needs in order to continue a paused turn. With Resumable Messages (beta), a request that resumes in a Message Batch finishes with exactly one `assistant` message. That message gathers the blocks from all responses in the turn so far, including those before the most recent one. If the turn has no complete block yet, the message is left out entirely.